**I planned to have a strong Claude model check in every few steps on the small model we're required to run tasks with. Good design for cost?**

Drop the check-ins. When an app is constrained to a cheap or non-Claude executor (the model doing the actual work), the shape that can pay for itself is one planning call by the strong model up front, with zero interaction between the models mid-run. The strong model writes its plan once, and the executor then proceeds alone. Ongoing supervision is outside that documented exception. Note the word "can": this is a case worth a task-shape preflight in an eval-driven cost-reduction search, and multi-model setups usually lose to one strong model at the right effort. Measure the plan-once design on your own eval before adopting it.